**How to try SDK-based compaction and verify its output**

These steps use the Anthropic Python SDK (0.74.1 or later) and its beta tool runner. SDK-based compaction summarizes the conversation and clears it when token usage exceeds a threshold. Choose it for an older model or to summarize with a cheaper model. With Opus 4.6, server-side compaction is recommended.

1. **Enable it with a low threshold.** The default `context_token_threshold` is 100,000, and 5,000 makes compaction visible in a short run.

```python
runner = client.beta.messages.tool_runner(
    model=MODEL,
    max_tokens=4096,
    tools=tools,
    messages=messages,
    compaction_control={"enabled": True, "context_token_threshold": 5000},
)
for message in runner:
    print(message.usage.input_tokens)
```

2. **Look for the drop in input.** The Claude Cookbook tutorial "Automatic context compaction" (November 24, 2025) used this threshold on five support tickets. Its input went from 4,934 tokens on turn 16 to 1,774 on turn 17, the first turn after compaction.

3. **Note where in the work it fired.** Token counts decide the timing, so a task can be interrupted midway. The tutorial's two compactions landed after step 2 of 7 on TICKET-3 and after step 3 of 7 on TICKET-5.

4. **Read the summary before writing your own prompt.** The `summary_prompt` field is optional. Without it, Claude's summaries in the tutorial covered the overall task, items completed, the item in progress, next steps, knowledge gathered and work left.

5. **Compare consecutive summaries.** Check that older results persist. In the tutorial, the later summary kept the task overview and the TICKET-1 and TICKET-2 records from the earlier one, and extended them with TICKET-3, TICKET-4 and the still-open TICKET-5.